**Missing exclusive-use checkbox in Connect storage**

**Use this storage destination exclusively for one of your customers** is the checkbox you select, along with a user profile, when connecting a customer's bucket for Enterprise Frontier Safeguards (EFS) in the Claude Console. If the **Connect storage** dialog box doesn't show it, cancel the dialog. Register the bucket through the Claude Platform Admin API instead, with the customer's user profile ID in `user_profile_id`:

```
POST /v1/organizations/external_storage
```